**The Claude Console setting that turns off images and PDFs by URL**

The Claude Console lets an organization admin turn off images and PDFs by URL. For a self-hosted Claude Managed Agents server, the admin makes the change in the organization that owns the server's Developer API key. The scope is wider than one server: every application in that organization is subject to the setting once it is applied.